**We run on several clouds. Can I hardcode one model string for Claude Sonnet 5.5 everywhere?**

Almost, but Amazon Bedrock breaks the pattern. The plain ID `claude-sonnet-5-5` works on five platforms, while the two Amazon Bedrock variants each add a prefix:

| Platform | Model ID |
| :---- | :---- |
| Claude API | `claude-sonnet-5-5` |
| Microsoft Foundry | `claude-sonnet-5-5` |
| Claude Platform on AWS | `claude-sonnet-5-5` |
| Claude Models on Google Cloud (Google managed) | `claude-sonnet-5-5` |
| Claude Models on Google Cloud (Anthropic managed) | `claude-sonnet-5-5` |
| Amazon Bedrock | `anthropic.claude-sonnet-5-5` |
| Amazon Bedrock (bedrock-runtime) | `global.anthropic.claude-sonnet-5-5` |

Note that Claude Platform on AWS is listed separately from Amazon Bedrock and uses the unprefixed ID. If either Bedrock variant is among your targets, keep the Claude Sonnet 5.5 model ID in per-platform configuration.